Each quarter a veterinary clinic chain's developer builds appointment summaries by hand in a spreadsheet library, and she wants Claude to produce the Excel file instead. Agent Skills fit this job: they are pre-built packages of expertise for tasks such as creating documents, used through the Claude Messages API.

Her request needs three pieces at once. The `model` has to support the code execution tool. The Skill has to be named under `container.skills`. And `tools` has to enable code execution, since Skills require it. In the Python SDK, with `client` already set up:

```python
response = client.messages.create(
    model="claude-opus-5-6",
    max_tokens=16000,
    container={
        "skills": [{"type": "anthropic", "skill_id": "xlsx", "version": "latest"}]
    },
    messages=[{"role": "user", "content": "Create a quarterly appointment spreadsheet with sample data"}],
    tools=[{"type": "code_execution_20260521", "name": "code_execution"}],
)
```

Naming the Skill alone does not cover the requirement; the tool entry belongs beside it.